**If `omits_unsupported_files` isn't on a Claude Design migration event, can I assume all files made it into the claude.ai artifacts?**

No. A migration can leave files out in other ways that this field does not record. On the Compliance API activity `design_systems_migration_started` (`GET /v1/compliance/activities`), `omits_unsupported_files` captures one specific choice. It is true when the member who started a migration of the whole organization chose to publish projects without the files a claude.ai artifact cannot hold, where those files were the only thing keeping a project from being published whole. In all other cases the field is absent, and that includes activities recorded before the field existed.